Transcripts, Safety Cases, summaries, and Safety Notices can be erased for good by the transcripts and review roles in a customer-owned Amazon S3 bucket in the Enterprise Frontier Safeguards (EFS) beta, whereas your team's responses are beyond those roles' reach. Object versions under `media/` can likewise be permanently deleted, by the media-erasure role. Only `slab/` has a bucket policy statement denying such deletes to everyone, and its name is `NobodyHardDeletesSlabVersions`.